Nobody at a small animation studio ever generated a certificate by hand. The installer handled that when the team linked Claude to its render-queue server. Now the lead developer wants to know which certificate dates to watch and where they are.

That MCP tunnel in Claude Enterprise uses the setup token certificate option, and its two certificate dates live in separate places.

The certificate authority (CA) that setup created shows its expiry date on the tunnel's page, which an Owner opens from **Organization settings > Tunnels** in claude.ai. That CA has to be replaced before the date arrives.

The server certificate's expiry date is in the install itself, and the job there is to check that the daily renewal runs. The tunnel's page never warns about the server certificate, and renewal doesn't check the CA's expiry, so the developer tracks both dates.